A nightly sync script at a logistics firm lists organizations and roles from the Compliance API without trouble. The developer adds a step to fetch the instructions that members saved for Claude, and that one call fails with 403 Forbidden while the rest keep succeeding.

The cause is the scope, meaning the permission granted to the Compliance Access Key. Listing organizations and roles needs `read:compliance_org_data`. The user preferences endpoint, `GET /v1/compliance/organizations/{org_uuid}/user_preferences`, needs `read:compliance_user_data`, and the organization scope doesn't stand in for it. Any key that lacks `read:compliance_user_data` receives a 403 from this endpoint.

To fix the script, she authenticates the new step with a Compliance Access Key (`sk-ant-api01-...`) that carries `read:compliance_user_data`. A key created with both scopes can serve the whole job. The endpoint is in beta and works only for Claude Enterprise organizations.